Total Operating Expenses, labeled `Total Operating Exp.` and followed by a % of revenue row, is the sum of four lines: research and development (Total R&D), sales and marketing (Total S&M), general and administrative (Total G&A) and depreciation and amortization. The first three carry their own % of revenue rows as well. This is how operating costs appear in the income statement template of the initiating-coverage skill, part of the equity-research plugin in Anthropic's financial-services repository.